**Checklist please: migrating our Claude Managed Agents webhook handler from one host to another.**

For Managed Agents webhooks (beta), replace the endpoint:

1. In the Claude Console, add a new endpoint with the new URL, subscribed to the same event types as the old one.
2. Save the signing secret it shows. Each endpoint has its own, so set `ANTHROPIC_WEBHOOK_SIGNING_KEY` to the new `whsec_` value.
3. Delete the old endpoint.

Do not leave a redirect on the old URL as a bridge. Anthropic never follows redirects, and the first `3xx` disables that endpoint immediately. The secret is the step people tend to overlook, and the old value belongs to the old endpoint only.